Agent events are one of three groups of events that an application receives from a Claude Managed Agents session (beta). The other two groups are session events and span events. Taken together, the three report the state of the session and the progress of the agent. They make up the incoming direction of the event flow, opposite to the `user.*` and `system.message` events that the application sends.